**Model access in Claude Enterprise: the two-level structure**

Organizations on the Claude Enterprise plan can decide which Claude models their members may use and how high an effort level members may select on each one. These controls are called model access settings, and they are found in Organization settings > Models. Three kinds of people can manage them: Primary Owners, Owners, and members whose custom role grants the Identity & Access permission.

The settings exist at two levels. At the organization level, each model is either enabled or disabled for everyone, and each enabled model can have a maximum effort level. At the custom role level, a role grants some subset of the organization's enabled models and can cap effort for each of them.

The organization level acts as a ceiling. A custom role cannot grant a model that the organization has disabled, and it cannot permit an effort level above the organization's cap for that model. Both levels start fully open: when the feature first becomes available, every model is enabled at its highest effort level, so members notice no difference until someone adjusts a setting.

Each level reaches a different group of people. An organization-level restriction binds every member, including Primary Owners, Owners, Admins, and Users. A role-level restriction binds only members whose role is set to "Custom." Someone with the User, Admin, or Owner role can use every model the organization has enabled, up to the organization's effort cap for that model.

One family of models is exempt from disabling. Haiku models are always available to every member and can't be turned off, which guarantees that each member has at least one model to fall back to.